**Worked Example: A Hotel Search in "Springfield" with the Tripadvisor Plugin**

This example follows an imagined conversation in which the model does what the Claude marketplace listing for the Tripadvisor plugin asks of it. The plugin gives Claude tools for querying Tripadvisor's hotels data, and the listing names three of them: `search_hotels`, `hotel_details` and `compare_hotels`.

**Step 1: The request.** A traveler writes, "Find me a hotel in Springfield." This is hotel research, one of the query types for which the listing says the plugin should be invoked. The others are comparison, rating checks, and gathering contextual data about a hotel's surroundings, such as attractions and amenities.

**Step 2: The clarification.** No search should run yet. The listing says the model must handle edge cases such as ambiguous location names, and it gives "Springfield" as its own example. The required response is to seek clarification first, so the model asks which Springfield the traveler means.

**Step 3: The search.** Once the traveler has identified the place, the search for hotels in that area can go ahead.

**Step 4: The follow-ups.** The traveler picks two hotels from the results and asks how they compare, then asks what attractions are near one of them. Both questions fall within the listed uses. The plugin's tools operate on specific Tripadvisor location or hotel IDs, which are the identifiers for a particular place or property. According to the listing, follow-up requests should re-use these identifiers to refine results accurately, so the model carries the same IDs into each later request.